**Q: The secs values in the Claude Cookbooks' sweep.jsonl are wall-clock times measured on the client, correct?**

They aren't. In `sweep.jsonl` and `baseline.jsonl` from the Claude Cookbooks latency optimization results, `secs` and `call_secs` start from the service's own timing of each request. A step that only the test harness adds is subtracted, and a fixed 0.13 seconds per call is added to stand for the network.

`call_first_token_secs` is likewise the service's own timing: its time to the first generated token, thinking included, plus the same fixed 0.13 seconds. Client-side timing appears in a different file, `race.jsonl`, whose seconds were measured by the client that ran the loop and include the network.